A developer building a library catalog assistant sees that Claude's tool lookup returned only a tool's name, with no description or schema. Assuming Claude needs the rest, he starts writing a function that swaps each name for its full definition before the next request.

He can delete it. In the Claude API's tool search tool, available on Claude 4.5 and later models, results arrive as a `tool_references` array of small pointers:

```json
"tool_references": [{ "type": "tool_reference", "tool_name": "renew_loan" }]
```

The API automatically turns each `tool_reference` into the complete definition before showing it to Claude. The developer never performs that expansion. His one obligation is to provide all matching definitions in the `tools` parameter, so the entry for `renew_loan`, with its `name`, `description` and `input_schema`, travels with every request even though it is marked `defer_loading: true`.